**Q: Intercom plugin for Claude Code: which skills ship with it?**

It provides three core skills, each handling a different job. Intercom Analysis answers questions about your support data by retrieving conversations, finding recurring themes and producing pattern reports. Customer 360 assembles a full profile of one customer in a single view. Install Messenger generates the backend and frontend code that adds the Intercom chat widget to an app. The three skills also start differently. Intercom Analysis activates automatically when you ask about your support data, while Customer 360 is invoked with `/intercom:customer-360` and Install Messenger with `/intercom:install-messenger`.